**Q: Does layout survive when Claude reads a PDF, or does the whole thing get treated as one flat blob of words?**

Claude can understand a PDF's document structure and formatting, along with its text, embedded images and charts, and tables. When you pass the file through the Claude API as a `"document"` content block with the media type `"application/pdf"`, you can ask about how the document is organized as well as what it says. For instance, the text block that follows the PDF in your user message could ask Claude to outline how the document is arranged. This is part of why Claude's PDF handling counts as more than simple text extraction.